**My approval prompts for workflow tools appear minutes late, or the run just hangs. The same client is fine with a single agent. What's different?**

Your client probably waits for a `session.status_idle` with `requires_action` before it looks for pending calls. With a dynamic workflow run in Claude Managed Agents (beta), the session stays `running` and sends no `session.status_idle` while the run's other threads are working, so that trigger doesn't arrive in time. React to the tool-use events themselves as they come in: `agent.tool_use`, `agent.mcp_tool_use` or `agent.custom_tool_use`. Custom tool calls, tool confirmations and sandbox tool calls on a self-hosted sandbox from the run's threads all appear on the primary thread's stream, which is the session-level event stream you already read.